**Postmortem: three obstacles before our connector review request went through**

**Background.** We wanted Claude to offer **Continue with Claude** to people who add our calendar connector. That feature, sign-up from your connector, belongs to the Signing in with Claude beta, and Anthropic reviews a connector before turning the dialog box on. Requesting the review took longer than we planned.

**Obstacle 1: the wrong account.** Tomás was an Admin in both the Claude Console organization and our claude.ai Team organization. Finding the connector in the Console and requesting its review takes one Claude account that holds the Console Admin role plus a claude.ai role that manages the listing. The claude.ai Admin role can't manage listings. On a Team or Enterprise plan, an Owner or Primary owner is the role to use, and a custom role might not work. Aiko, an Owner, was given the Console Admin role and took over.

**Obstacle 2: the app wasn't ready.** Our live server's OAuth app still read **Testing**. A connector review is usually requested when the app is **Active**, **Who can link** reads **Any Claude user**, and no other review is open, counting any earlier connector request. We published the app for review and waited for both values. We also showed the Claude sign-in button to all visitors, because people who sign up through the dialog box need it to sign in again.

**Obstacle 3: the wrong workspace.** Aiko's first request failed because she was in a project workspace. Requests work only from the organization's default workspace.

**Resolution.** From the default workspace, she clicked **Submit for review** under **Connectors** on the app's **Settings** tab. One request accepts up to 10 connectors whose servers use the app's client ID. The Console might also allow submitting connectors with the app's own review, and some changes and data settings block or cancel a request.